**The score of a model-graded eval**

The score in the model-based grading example of the Claude Cookbook recipe "Building evals" (March 3, 2024) is the percentage of answers that Claude labels 'correct'. In the Python below, `outputs` holds the completions, `eval` holds the questions with their golden answers (the grading criteria), and `grade_completion` asks Claude to judge one output and returns its label.

```python
grades = [
    grade_completion(output, question["golden_answer"])
    for output, question in zip(outputs, eval, strict=False)
]
print(f"Score: {grades.count('correct') / len(grades) * 100}%")
```